A parking-payments app answers drivers' questions with Claude, and its on-call engineer has a weekly reminder to check how much prepaid balance is left in the direct Anthropic account. The team is shifting traffic to Claude Platform on AWS, and he wants to know what becomes of that chore and where a cap on spending goes.

Claude Platform on AWS bills through AWS Marketplace, and usage is charged in Claude Consumption Units, which take the place of prepaid credits for the new organization. Spend limits have not moved to AWS: he sets them in the Claude Console.

He should keep the reminder until the migration ends. Billing stays separate during the transition, and the existing organization keeps its current billing, so whatever traffic still runs through the direct account continues to be paid for the old way.